**Q: New to Claude Code skills. I invoked mine and got "No shell command in pr-summary was run". Is this a permissions thing?**

It points to a different problem. The message `No shell command in <name> was run`, where `<name>` is your skill, means one of the skill's shell commands contains a character that the tool doesn't accept. Those shell commands are the `` !`<command>` `` placeholders or ` ```! ` blocks that Claude Code runs before sending the skill to Claude.

The fix is to find that character in the command and remove it; Claude Code's error reference explains how. The other errors use different wording: a deny rule produces `Shell command permission check failed for pattern "..."`, and a command that runs and fails produces `Shell command failed for pattern "..."`.